**Cost guard removed the advisor mid-turn and the request was rejected**

*Our middleware deletes Claude's advisor tool from `tools` when spend crosses a threshold. Usually that works, but sometimes we get a 400. What differs on those requests?*

Probably a consultation was still pending. With the advisor tool (beta, Messages API), the executor model's call to the advisor model is pending whenever the assistant content contains the advisor's `server_tool_use` block without an `advisor_tool_result` answering it. That block needs a tool definition to run against, so a resume request without the advisor tool returns a 400 `invalid_request_error`. Have the middleware check for an unanswered block and keep the tool until the result arrives. A history with thinking blocks is a separate possible cause of a 400 on removal.